Subtitle-formatting rules for an indie film distributor have been proofread twice but never run on a real subtitle file. The developer plans to ship them on more than one Claude model and assumes that good wording will carry over.

These rules form an Agent Skill on Claude Platform, and a good Skill is tested with real usage. It should also be tested on every model it is planned for. Skills act as additions to a model, so how well a Skill works depends on the model underneath it. For instance, what works perfectly for Claude Opus might need more detail for Claude Haiku.

The developer runs actual subtitle jobs through the Skill on each planned model. Because this Skill will serve several models, the goal when revising is a set of instructions that works well with all of them.